The `anthropic-beta` header for an organization webhook resource in the Anthropic Terraform provider draws its values from three places. The value `webhooks-2026-10-07` is always sent, the provider's `betas` are included as well, and further values can be added on the individual resource. That last set comes from the optional `betas` argument (List of String) of `anthropic_beta_organization_webhook`.